**Q: I'm adding an MCP server to a Managed Agents agent with the Anthropic Terraform provider. The endpoint address is flagged as a sensitive value, right? And what else goes in an entry?**

Yes. In the `anthropic_beta_agent` resource, every `mcp_servers` entry requires a nested block called `url`, and that block has two optional attributes. The inner `url` is the MCP server's endpoint URL, a string marked Sensitive in the schema. The other is `name`, a unique server name of 1-255 characters, which `mcp_toolset` configurations use to refer to the server.

```terraform
mcp_servers = [{
  url = {
    name = "my-server"
    url  = "https://example.com/mcp"
  }
}]
```

Each server must also be referenced by an `mcp_toolset` in `tools`, because unreferenced servers are rejected.